# The prep file and the chat close in `/pre-meeting`, compared

A run of the `/pre-meeting` skill, from Anthropic's Claude for Financial Advisors plugin, yields two pieces of writing. One is the prep document that an advisor takes into a client review. The other is the close, the chat message in which Claude ends its reply. The skill gives them different rules.

| | Prep document | Close |
|---|---|---|
| Claude in the first person | Never, even if the client will not see the file | Not covered by the ban, since it is a chat message |
| Role | Snapshot, portfolio review, agenda and talking points | Reports writes and offers further reads and export |

In the document, the voice is the advisor's or no one's. Ordering matters as well: Claude is told to lead with underperformance in the portfolio instead of tucking it away.

The close is where Claude accounts for changes in connected systems. Anything created or renamed there is named in plain English, and the statement informs the advisor without asking for approval a second time. The skill's own sample line uses the first person:

*"Along the way, in order to generate these materials, I created the Henderson Family — Pre-Meeting 2026-09-25 portfolio for you in [system]."*

A portfolio like that one is saved to the analytics platform so that risk and stress-test analytics can run. One limit applies before any such write can be reported: the skill prohibits a saved portfolio constructed from positions that did not come from the advisor.